The recipes in `extend/`, a directory of the anthropics/agent-sdk-workshop repository, teach no new concepts. Each one applies patterns that the Agent SDK workshop has already shown in its guided demo and its breakouts, which are the agent setups kept under `02-breakouts/`. Adding a tool, adding a sub-agent, building a new breakout or connecting a real API all build on what a participant learned in those earlier parts of the workshop.